**Q: Our team planned to use Managed Agents with MCP servers on Microsoft Foundry, same as on the Claude API. Does that carry over?**

Plan around the Messages API instead. On Microsoft Foundry, the MCP connector, which connects Claude to remote Model Context Protocol servers, is offered in beta for all models through the Messages API. Managed Agents isn't listed for the connector on Foundry. The platforms that list both products are the Claude API, Claude Platform on AWS, and Claude Models on Google Cloud (Anthropic managed).

In practice, a Foundry integration sends `mcp_servers` and a matching `mcp_toolset` in `tools` on each Messages API request, with the beta header `mcp-client-2026-11-21` or `mcp-client-2025-11-20`.